Laying out the quick-reply buttons for a cosmetics shop, a frontend developer needs to know the longest label she might receive, how many buttons there can be, and whether stray hidden characters or blank labels could reach her code.

In anthropics/commerce-agents these buttons are suggestion chips, sent through the `present_suggestions` tool. Their payload, `PresentSuggestionsPayload`, is cleaned by `sanitize_suggestion_chips` in `commerce_common/fencing.py`. The function takes out invisible and control characters, collapses whitespace, and drops chips that are empty. It limits each chip to 80 characters and the set to four at most. If no chip survives sanitizing, the payload fails. She can therefore size her layout for one to four non-empty labels of up to 80 characters each.